"Your practice profile learns" is the note that the `cold-start-interview` skill of Anthropic's employment-legal plugin tells Claude to end setup with, after the configuration has been written. The practice profile is that configuration. According to the note, the profile gets better as the user works with the plugins. It also explains that when a skill's output feels off, the cause is usually a position that needs tuning, and that the output will tell the user which position it is.